**Between cost and mechanism, which one wins when they disagree in a Claude cost-reduction search?**

Neither outranks the other; a change needs both. The mechanism is the cause of savings you predicted, such as fewer tool calls after removing duplicate lookups. If that mechanism shows up but cost ties with the incumbent, reject the change: it is an edit that didn't bite. If cost drops but through the wrong mechanism, reject that too, because the saving is an unexplained confound that will not survive production. Adoption in an eval-driven search requires a cost win beyond the registered margin, the predicted mechanism in the measurements, and a held-out score within the stated quality band.